The word `healthy` is what confirms that a Docker Compose deployment of self-hosted Claude Managed Agents accepted its new settings. Look for it in the output of `docker compose ps cma-server`. The result of `docker compose restart cma-server` can't tell you, since that command succeeds whether or not the server manages to start. The restart is still required after each edit, and you run it from the directory holding the settings file. That file is `compose.config.yaml`, found next to `docker-compose.yml` in the archive you extracted.